If a Team or Enterprise Primary Owner finds that the link to their organization's Claude data no longer opens, running the export again is the way to get a fresh one. Possible causes are that 24 hours have passed since the link was created or that it was already used, because a single use may be all it allows. Downloading also depends on being signed in. Saving the file as soon as the email arrives is the recommended handling of an organization data export link.